# Glossary entry: open run (Claude Managed Agents)

**Where it applies.** Dynamic workflows in Claude Managed Agents, which is in beta under the header `managed-agents-2026-04-01`.

**Definition.** A workflow is a program that an agent writes to run many agents, and a workflow run is one execution of it. The run is open from its `workflow_run.created` event until its `workflow_run.status_ended` event.

**Open does not mean working.** A paused run is open too. Left alone, it ends only when its lifetime passes. The clock keeps running through the pause, so a run can close with `timeout_error` having never resumed.

**How to tell a run's state.** Four session event types carry state: `workflow_run.created`, `workflow_run.status_running`, `workflow_run.status_idle` and `workflow_run.status_ended`. Two more, `workflow_run.phase_started` and `workflow_run.phase_ended`, carry progress. If no status event exists for a run, it hasn't started running. The events have one blind spot: a run that paused after an interrupt might still show as running.

**Related error code.** `"workflow_run_open"` appears in `error.details.error_code` on a 400 response. Three requests can meet it:

| Request | Result with a run open |
| --- | --- |
| Update the session's `agent` | Refused while any run is open, paused runs included |
| Archive one of the open run's threads | Refused, unless the server has already archived that thread |
| Archive or delete the session | Might be refused, might succeed |

**Usage note on threads.** A run's agents work in session threads that the server creates. The server also archives them, so a client has no thread cleanup to do. The refusal in the second row holds whether the run is running or idle.